**Code review: argument order in nested beta organization methods (Anthropic Python SDK)**

The change under review uses `client`, an Anthropic Python SDK client, and makes four beta calls:

```python
org = client.beta.organization
org.rbac_groups.members.remove(rbac_group_id, user_id)
org.plugins.versions.retrieve(plugin_id, version)
org.plugins.versions.download(plugin_id, version)
org.plugins.installation_settings.remove(plugin_id, target)
```

All four lines share one mistake. They pass the parent ID first and by position, but these methods take the child identifier first and accept the parent ID only as a keyword.

*Removing a member.* The signature is `members.remove(user_id, *, rbac_group_id)`. It calls DELETE /v1/organizations/rbac_groups/{rbac_group_id}/members/{user_id} and returns `BetaDeletedRBACGroupMember`. The neighboring `members.list` and `members.add` do start with `rbac_group_id`, so their order cannot be copied here.

*Plugin versions.* Both `retrieve(version, *, plugin_id, **params)` and `download(version, *, plugin_id, **params)` lead with `version`. The first returns a `BetaPluginVersion` from GET /v1/organizations/plugins/{plugin_id}/versions/{version}. The second adds `/content` to that path and returns a `BinaryAPIResponse`.

*Installation settings.* `remove(target, *, plugin_id)` sends DELETE to /v1/organizations/plugins/{plugin_id}/installation_settings/{target} and returns `BetaDeletedPluginInstallationSetting`. Its sibling `update(target, *, plugin_id, **params)` sends POST to the same path and returns `BetaPluginInstallationSetting`. Only `installation_settings.list(plugin_id, **params)` puts the plugin first. It calls GET /v1/organizations/plugins/{plugin_id}/installation_settings and returns `SyncPageCursor[BetaPluginInstallationSetting]`.

The requested revision:

```python
org = client.beta.organization
org.rbac_groups.members.remove(user_id, rbac_group_id=rbac_group_id)
org.plugins.versions.retrieve(version, plugin_id=plugin_id)
org.plugins.versions.download(version, plugin_id=plugin_id)
org.plugins.installation_settings.remove(target, plugin_id=plugin_id)
```